**The `source` path of a marketplace plugin entry**

In a Claude Code `marketplace.json`, a plugin entry's `source` says where the plugin is fetched from. For a plugin stored inside the marketplace directory, it is a relative path written from the marketplace root. The root is the directory that contains `.claude-plugin/`, not the `.claude-plugin/` folder where the file is saved. A plugin at `my-marketplace/plugins/my-first-plugin` therefore gets this entry:

```json
{
  "name": "my-first-plugin",
  "source": "./plugins/my-first-plugin"
}
```

No `..` is needed, and `claude plugin validate` reports a path containing it as invalid.